Marcus is on call for a customer-facing chat product, and he keeps getting paged for failed responses. Every page lines up with a user pressing Stop, and the app tears down the conversation each time as if it had crashed.

The product is built on the Agent SDK with streaming input, and its Stop button calls `interrupt()`, which lives on the `Query` object in TypeScript and on the `ClaudeSDKClient` in Python. Calling it during a response makes that response end with a result message whose `subtype` is `error_during_execution`, so that value is the expected outcome of a stop.

The session remains open, and Claude can answer a later message in it. One TypeScript caveat applies: when the interrupted response is the last one, the loop over `query()` yields the error result and then throws.